`next_deadlines` is a computed list attached to each asset in the register of the `/ip-legal:portfolio` skill, from Anthropic's claude-for-legal repository. It is refreshed when the skill runs with `--report` or `--audit`. Every entry has six fields, as in the template's US trademark example:

```yaml
    next_deadlines:
      - type: "§8 Declaration of Use"
        due_date: "[YYYY-MM-DD]"
        grace_end: "[YYYY-MM-DD or null]"
        basis: "5th-6th anniversary of registration"
        action: "File §8 Declaration of Use (or excusable nonuse)"
        status: "upcoming"
```